"Validate upfront" and "fail fast" are the first two best practices in the authorization-patterns reference of the partner-built Zoom plugin in Anthropic's knowledge-work-plugins repository. Validating upfront means checking all permissions before starting a chain of Zoom API calls, where each step may need different scopes and permissions. Failing fast means returning clear error messages that state the required scopes. A scope is an OAuth permission carried by the access token, such as `meeting:read` or `recording:read`.